A test run of the Anthropic SDK for Rust with `SKIP_MOCK_TESTS=true` verifies nothing in `tests/resources`, because those tests exit immediately. That directory is the only one under `tests/` that depends on the mock server. Checking the crate without its default features as well is done by `./scripts/lint` and `./scripts/test`, whereas a fast pass uses `cargo fmt`, `cargo clippy` and `cargo test` directly. Both the README's examples and those in doc comments are compiled as doc tests in the `anthropic-sdk-rust` repository.